**I'm setting up logging for our Claude calls. What's worth saving from each response so a single call can be traced later?**

Save the `request-id` response header. The Claude API includes it in responses as a globally unique identifier for that request, and it is the value to include when you contact support about a specific call. It looks like this:

```
request-id: req_018EeWyXxfu5pfWkrYcMdjWG
```

If you run on Claude Platform on AWS, responses carry a second identifier: the AWS request ID, in the `x-amzn-requestid` header. It comes alongside the standard `request-id` and doesn't replace it, so logging code on that platform has two IDs to handle.